A chief financial officer approved several AI trials and now cannot find their effect in the accounts. Asked by Anthropic about enterprises that came out of 2025 worried about their AI investments, Justin Spratt, Executive, AI Partnerships at the Australian AI and data analytics company Quantium, described C-level anxiety about pilots that didn't translate into value. In some cases, he said, big deals landed without execution plans or transformation roadmaps, and people weren't brought along far enough to extract economic value. His explanation was that "AI moves at the speed of culture," and that the rate-limiting factor at scale is change management, not technology. That is why, he said, Quantium rolled Claude across its own organization first, and why leadership role-modeling and training sit at the centre of its client work.